Pressing Stop in a Claude Desktop Code tab session may leave some work going in a third-party (3P) deployment. Since v3.1623.0, released on 2026-10-20, that work runs in the background regardless of a request from Claude to run it in the foreground, so Stop does not end it. The work in question belongs to subagents, and from that version a subagent can also be a fork of the conversation.